**Troubleshooting: an MCP application shows an outdated tool list**

*Symptom.* An AI application built on the Model Context Protocol (MCP), version 2026-07-28, offers the LLM a tool that the MCP server no longer provides, or it lacks a tool that the server has added.

*Background.* A server's tool list is not fixed. Server state, external dependencies and user permissions can each make tools appear or disappear. MCP notifications, which are messages that a server sends without expecting a reply, help the MCP client keep its view of the server's capabilities consistent and current.

*Check 1: the subscription.* Change notifications are opt-in. The server sends `notifications/tools/list_changed` only to clients that requested `"toolsListChanged": true` in the filter of a `subscriptions/listen` request, and only servers that declared `"listChanged": true` in their tools capability offer it. The `notifications` field of the `notifications/subscriptions/acknowledged` message shows which requested types the server agreed to honor. The application needs to keep this stream open for the changes it cares about.

*Check 2: the handler.* Receiving the message is only the start. On arrival, the application should immediately refresh its tool registry, typically with a `tools/list` request, and then update the capabilities available to the LLM. A handler that logs the event and does nothing else leaves the list stale.

*Check 3: polling.* If the subscription and handler are both correct, a notification may have been missed. Delivery is best effort, and transport reconnects are a particular risk. Notifications let a client poll less often, since it learns when updates occur, but they do not replace polling. An application that removed polling altogether should restore it to preserve freshness.